A live trivia service answers many players at once, so its Python backend uses the `AsyncAnthropic` client. A teammate offers a logging function from a synchronous script, written with a plain `def`, to print each Claude request.

That function needs converting first. It is middleware, code the Anthropic Python SDK runs around each send, and `AsyncAnthropic` accepts only async middleware. Three things change: the function is declared with `async def`, the forwarding call becomes `await call_next(request)`, and the types become `AsyncCallNext` and `AsyncAPIResponse` in place of `CallNext` and `APIResponse`.

```python
async def logging_middleware(
    request: APIRequest, call_next: AsyncCallNext
) -> AsyncAPIResponse[Any]:
    print(f"-> {request.method} {request.url}")
    response = await call_next(request)
    print(f"<- {response.status_code}")
    return response


client = AsyncAnthropic(middleware=[logging_middleware])
```

Code above the `await` runs on the way out, and code below it runs on the way back.